**Bulk API 2.0 query jobs in Salesforce**

A bulk query job exports the results of a SOQL `SELECT` statement from Salesforce asynchronously. The API reference in the `salesforce-api` skill of Anthropic's claude-tag-plugins repository lists three endpoints, for creating the job, polling its status and downloading its output:

```
POST /jobs/query                    {operation:"query"|"queryAll", query:"SELECT ..."}
GET  /jobs/query/{jobId}
GET  /jobs/query/{jobId}/results    params: locator, maxRecords
```

Results download as CSV. The `Sforce-Locator` header, a continuation token for bulk query results, paginates the download.